**An upgraded agent gained an ability that was never requested**

Before its upgrade, a Claude Managed Agents (beta) agent on the `coordinator` type could not start background multi-agent runs. Afterwards it could, although the update said nothing about them. The explanation lies in how a type change works: the previous `multiagent` block is replaced in full, and each member missing from the new one receives its default, which for `workflows` is enabled. A move to `multiagent_20261001` is therefore written as a single `agents.update()` that spells out the entire block, including the wanted `workflows` value.